**The repetitive-files check in the Plugins API**

The repetitive-files check belongs to the content scan in the Plugins API, the Claude Enterprise API for managing an organization's plugins. The scan refuses a version whose files, taken together, unpack to more than 50 times the size of the archive that Anthropic stores for it. Anthropic can change that limit. While content scanning is on, uploading such files returns `400`, and the error's `message` says that the files are too repetitive. To get past it, remove or shorten the repetitive file, which is often a log or a data file.